**`ccr_agent_proxy_credential_updated` versus `ccr_agent_proxy_credential_rotated`**

`ccr_agent_proxy_credential_updated` and `ccr_agent_proxy_credential_rotated` can each record a replaced secret on a Claude Tag Bundle credential in the Activity Feed. The `updated` event is recorded when a request to the Claude Tag API (beta, Claude Enterprise only) replaces the secret, and the credential keeps its `id`. The `rotated` event is recorded when a person enters a secret in claude.ai, and the credential gets a new `id`.